**Questions and answers: adding to and removing the Claude Code VS Code extension**

**A coworker sent me a `vscode://anthropic.claude-code/install-plugin` link. Does opening it install something?**
No. That URL belongs to the Claude Code VS Code extension and leads to one specific plugin. It launches or focuses VS Code, opens the chat panel, and shows the plugins dialog at that plugin's scope choice. Until you pick a scope, nothing installs.

**Can I switch the extension off without removing it?**
Yes. In VS Code's Extensions view, select **Claude Code** and choose **Disable**. The extension stops running and stays installed.

**I only want it off for the project I'm in. Is that possible?**
With **Claude Code** selected in the Extensions view, open the dropdown on the **Disable** button and choose **Disable (Workspace)**. That turns the extension off for the current workspace.

**How do I remove it?**
Choose **Uninstall** in the same place: the Extensions view, with **Claude Code** selected.

**Does uninstalling clear everything?**
It removes the extension, but some data remains afterward. You can remove that leftover data once the uninstall is done.

**Could the extension come back after I uninstall it?**
It can, because the Claude Code CLI (the `claude` terminal command) is able to reinstall it. After uninstalling, you can keep the CLI from doing so.